# Worked example: a download error in a Claude Desktop SSH remote session

A developer opens an SSH remote session from Claude Desktop on her laptop (the device) to a Linux x64 build host. SSH connects, then setup stops with `Sign in to your network or ask your IT team to allow <address>`. **View details** shows `[DOWNLOAD_GOT_WEB_PAGE]` and `(server binary)`.

**Reading the message.** Download errors concern the device's attempt to fetch a program. `(server binary)` identifies the remote server, and `(cli archive)` would identify the engine. This particular code says that a web page arrived where the download should have been, such as a network sign-in page or a proxy's block page.

**Ruling out neighboring codes.** The administrator compares the alternatives:

- `[DOWNLOAD_BLOCKED]`: a proxy, a firewall, or the download server refused the download, for instance with HTTP `403`, `407`, or a certificate error.
- `[DOWNLOAD_BUSY]` (`Try again in a few minutes`): when it recurs, see whether a proxy limits downloads from `downloads.claude.ai`.
- `[DOWNLOAD_FAILED]`: check the device's connection.

**The fix.** The office network turns out to block `downloads.claude.ai`, so the administrator allows it. Had that been impossible, the offline installer for Claude Desktop would have been the route, because the SSH hosts run Linux on x64 (arm64 qualifies too).

**A second error.** The retry produces `Couldn't prepare the deploy locally` with `[ENOSPC]`. That code, like `[EDQUOT]`, signals a full disk or quota, and this opening phrase places the shortage on the laptop, so she frees space there. Without the phrase, she would clear space in the SSH user's home directory on the host. The same phrase paired with a network code such as `[ETIMEDOUT]` would mean checking the laptop's connection.